The Amazon Selling Partner plugin, which connects Amazon Seller Central to Claude and is currently in beta, includes three slash commands: `/sp-fix-listing`, `/sp-sales-drop` and `/sp-stockout-check`. Its Claude marketplace page lists them alongside the plugin's skills. The first deals with suppressed or inactive listings, the second with a drop in Amazon sales and the third with stockout risk in FBA inventory.